Claude Code v2.1.304 and later handle the rejection `context_management: Extra inputs are not permitted` with a single retry. When an endpoint refuses the beta-only `context_management` field, Claude Code sends the request once more with that field left out. Versions before v2.1.304 didn't retry this rejection. Anyone seeing the message on an older version should update Claude Code from the shell:

```bash
claude update
```